A business school lecturer is planning a class on startups that changed direction early. She wants an example in which a team noticed that its technology could do something larger than the product it was selling.

Emergent, which builds autonomous coding agents with Claude, fits. In Anthropic's case study, CEO and co-founder Mukund Jha said, "We've had three lives." The first life was an AI-powered QA (quality assurance) testing product. Its agents could navigate web applications, understand interfaces and verify functionality. On day one of Y Combinator, the team realized that an AI able to understand applications well enough to test them could also build them. Emergent pivoted immediately, from testing software to building it, which began the second of its three lives.